A touring musician's manager plans to line up concert clips for the coming week, but dates sometimes shift and she may need to pull a planned post. She wants to know whether scheduling in Claude can be undone. The OpusClip plugin for Claude has six social publishing tools, and one is named for exactly that:

```
opusclip_list_social_accounts
opusclip_create_social_copy_job
opusclip_get_social_copy_job
opusclip_create_post_task
opusclip_schedule_publish
opusclip_unschedule_publish
```

`opusclip_schedule_publish` has a counterpart in `opusclip_unschedule_publish`, the tool that answers her question. The other four relate to the rest of the posting work. `opusclip_list_social_accounts` concerns social accounts, the two social copy job tools create and get a job for post text, and `opusclip_create_post_task` concerns posting. OpusClip schedules or publishes clips to the social accounts that the user has connected.